Homeowners on a solar installer's website get estimates from an agent that asks the company's server for local sunshine figures. The developer's handler sends an approval message ahead of every answer, including these harmless lookups, and she wonders if that step is needed.

It isn't when the call is already permitted. In Claude Managed Agents, an `agent.custom_tool_use` event requests a custom tool, one the client runs itself. If its `evaluated_permission` is `"allow"`, the client runs the tool and sends one `user.custom_tool_result` event, with no confirmation event. `custom_tool_use_id` takes `event.id`, and the output goes in a text content block. In the Anthropic Python SDK, with `call_tool` written by the developer:

```python
if event.type == "agent.custom_tool_use" and event.evaluated_permission == "allow":
    client.beta.sessions.events.send(
        session.id,
        events=[{
            "type": "user.custom_tool_result",
            "custom_tool_use_id": event.id,
            "content": [{"type": "text", "text": call_tool(event.name, event.input)}],
        }],
    )
```

Calls marked ask or deny are handled differently.